# Questions and answers on Claude, Zener and Diode Computers

**Where did Anthropic describe its work with Diode Computers?**
The account appeared in "Making Claude a better electrical engineer", dated December 12, 2025. It covers a joint initiative to understand and improve Claude's ability to auto-generate reference designs, which specify the components that a chip needs in order to operate.

**What are Zener and pcb?**
Both are developed and maintained by Diode Computers. Zener, built on top of Starlark, is a domain-specific language for describing printed circuit board (PCB) schematics. The pcb tool provides automations on top of KiCad by using the Zener language.

**How did Claude Sonnet 4.5 score against specific models?**
A caption in the article reports blind head-to-head evaluations by Diode's electrical engineers. They chose Sonnet 4.5's reference designs over those from Sonnet 4 by 82% to 18%, and over those from Opus 4 by 60% to 40%.

**What did Claude Sonnet 4.5 do better?**
Anthropic found two differences relative to the other models tested. Claude Sonnet 4.5 followed the conventions and semantics of Diode's toolchain better, and it was more likely to notice small nuances in the documentation material.

**Is this kind of partnership limited to electronics?**
Anthropic says it is not. By its account, the arrangement can be replicated with any company in any domain or industry where Claude is deployed in an agentic manner on tasks with clear success and failure criteria. It describes tasks and workflows that need deep subject matter expertise, along with domain-specific processes, tools and workflows, as great candidates for closer collaboration.